**Verification Portal link limits for Claude user profiles?**

There are two. Linking connects an AWS account (for Amazon Bedrock) or a Google Cloud project (for Claude Models on Google Cloud (Google managed)) to the Anthropic organization that creates your user profiles. First, the Verification Portal refuses any account or project that's already linked to another organization. Second, it limits how many you can link.

Your Anthropic account team handles both cases: contact them to move a link or to link more. You also can't unlink an account or project yourself, so choose the organization carefully before the first link.